**Per-message effort in brief**

Per-message effort lets a developer raise or lower Claude's effort level while a conversation is already under way. It is a Claude API beta, offered on select models. The new level travels in a `system` message inside `messages` and governs later turns. The request's top-level effort value stays as it was, so the cached prefix of the conversation still matches and the prompt cache is kept.